An education company runs a tutoring app on Claude Platform and gives its curriculum writers Claude Enterprise. A developer planning to bring the company's own encryption key writes one line in the rollout plan: "Same key behavior everywhere, nothing else changes."

That assumption needs checking. With customer-managed encryption keys (CMEK), Anthropic encrypts certain data at rest using a key the customer holds, and the effects depend on the product. The product determines three things: what the customer's key encrypts, what remains under Anthropic's key, and which features turn off or change.

Before setup, the developer should review CMEK coverage separately for each product. Claude Platform coverage can be looked up by feature or by kind of data, which suits the tutoring app. Claude Enterprise coverage can be looked up by feature and also shows what users, here the curriculum writers, will notice.